Recursive deletes and similarly dangerous commands can be denied outright in Claude Code's settings, so they are not left to a classifier's judgment. Engineers at Nuro do exactly this, and the company also makes heavy use of skills. According to Anthropic's article "Running auto mode in production" (August 2026), these measures set the limits within which auto mode, the setting that screens actions with a classifier instead of approval prompts, operates at Nuro.